A data visualization contractor has a spreadsheet of a company's sales, margins and cash, and the analyst who sent it wrote only "make the usual graphs." She needs to know which form suits each series.

The report template in the initiating-coverage skill, from Anthropic's anthropics/financial-services repository, specifies them:

- Revenue Growth Trajectory: a line chart of historical revenue, annotated with key milestones and labeled with growth %.
- Gross Margin Evolution: a line chart with annotations explaining margin drivers such as scale, pricing and mix.
- Operating Margin Progression: a waterfall from gross margin to operating margin, or a line chart of the EBITDA margin trend.
- Free Cash Flow Generation: a combo chart with bars for FCF (free cash flow) and a line for FCF margin %.

The template has charts generated as images with Python (matplotlib/plotly) before the Word document is created.